**Q: Two sessions share a memory store. When one saves a note, how does it get to the other, and does the agent need a special tool for it?**

The standard agent toolset does the job in Claude Managed Agents (beta). Writes under the store's mount path, its directory inside `/mnt/memory/`, are persisted to the store and stay in sync across sessions sharing it. Writes elsewhere under `/mnt/memory/` fail, since that parent directory is mounted read-only.

Self-hosted sandboxes have no live mount. Each store's directory is a local copy that the environment worker syncs, so a change reaches the store and other sessions only at a sync. On Amazon Bedrock, the agent uses service-run memory tools instead of a mounted directory.